**Q: What final check does the Claude for Manufacturing plugin ask its skills to run before a reply goes out?**

The plugin's `secret-config.md` has each skill read the reply once more and look for two things. One is any run of eight or more characters from a credential the user pasted. The other is any rate number the user typed that appears outside the approval draft, the place in `onboarding` step 10 where rates are shown once for the plant to check. If either turns up, the skill rewrites the sentence around a neutral phrase: "the token you pasted" for a credential, or "the rate you gave" for a rate.